Why would a Claude eval case never end even though the runner aborts streams that go silent? A hung stream is not necessarily silent: its keepalive signals can continue without end, so the inactivity timer may never trigger. The runner needs a cutoff that counts total time for the case no matter what the connection is sending, then fails the case and labels it a timeout instead of scoring zero. That cutoff is the hard per-case wall-clock ceiling.